An owner setting up Anthropic's Small Business plugin gets to review what Claude has gathered before it is saved. In an example session with a fictional owner, Claude displays the draft, invites corrections and asks "Look right?" The draft lists Business, Size, Top headaches, Connected tools, Country, Currency, Financial year end, Weekly cadence and Onboarded. Showing this business profile ahead of writing it is one of the pass criteria for the smb-onboard skill.